**How to prepare a first Zoom RTMS backend**

These steps follow the `zoom-rtms` skill in the partner-built Zoom Plugin (anthropics/knowledge-work-plugins repository). Zoom Realtime Media Streams (RTMS) sends live Zoom media to a backend, and the skill orders its lifecycle as Webhook -> Signaling -> Media -> Streaming.

1. **Settle on an implementation approach.** The skill rates the SDK as best for most use cases, since it takes care of the WebSocket complexity, reconnects automatically and needs less code. A manual WebSocket implementation suits custom requirements. It gives full control of the protocol, at the price of more code and reconnection logic that you write yourself.

2. **Acknowledge the webhook first.** Return 200 immediately and start processing only afterwards. According to the skill, Zoom retries when the response is delayed, and those retries produce duplicate connections.

3. **Work out which media to request.** Each media type has a bitmask value: Audio=1, Video=2, Share=4, Transcript=8, Chat=16 and All=32. To ask for several types, join their values with bitwise OR. A backend that wants audio and the transcript uses 1|8, which equals 9.

4. **Keep both connections alive.** The signaling connection and the media connection each deliver heartbeat messages with msg_type 12. The client has to reply to them with msg_type 13, or the connection is closed.

The skill keeps working code for the two approaches in `examples/sdk-quickstart.md` and `examples/manual-websocket.md`, and it documents audio, video, transcript, chat and share in `references/media-types.md`.